**Claude Mods (Claude Code 2.1.287)**

Claude Mods is a plugin capability that Anthropic added to Claude Code, its agentic coding tool, in version 2.1.287. The changelog describes it in one line: "plugins may now modify deeper behavior". The same release shipped a built-in mod named "You should know", in which a side agent flags things that the user or Claude might miss.